**The four layers of an iOS Meeting SDK app**

The Zoom plugin is a partner-built Claude plugin in Anthropic's knowledge-work-plugins repository on GitHub, made for planning, building and debugging Zoom integrations. Its Meeting SDK skill includes an iOS architecture guide, at `partner-built/zoom-plugin/skills/meeting-sdk/ios/concepts/architecture.md`, which divides an iOS app built on the Zoom Meeting SDK into four layers.

The first is the app layer, written with UIKit or SwiftUI. The guide names both frameworks together, as the "UIKit/SwiftUI app layer."

Second comes the meeting orchestration layer, which has two parts: a state machine and delegate fan-out. A state machine is a component that holds one state at a time and moves between states by defined transitions. A delegate is an object that receives callbacks, and fan-out is the passing of those callbacks on to several recipients.

The third is the SDK adapter layer. It consists of wrappers around the MobileRTC services, which the guide calls "MobileRTC service wrappers."

A backend signature/token service completes the model. It is the only one of the four layers that the guide labels as backend.

Two of the four entries come with a stated list of contents. Orchestration means the state machine plus delegate fan-out, and the adapter means the MobileRTC wrappers. The app layer and the backend service are identified by name alone, the first by its UI frameworks and the second by the signatures and tokens that it handles.